A record that arrives at `/v1/logs` on your OpenTelemetry collector from Claude for M365 without an `event.name` is not one of the `office_agent.*` records for a prompt, model call, or tool call, all of which carry that attribute. It marks a warning or error logged by the Claude add-in in Excel, PowerPoint, Word, or Outlook. Turning traces off in a settings document does not stop such records, and no way of configuring a custom collector excludes them. These are the add-in's diagnostic log records.